**I searched a Claude model's metadata for a field called "vision" and found nothing. Where are the feature flags?**

Vision is listed under the name `image_input`. On a model object from the Claude Models API, feature support sits inside `capabilities`, and each path ends in `supported`. These are four of the paths, shown with the Anthropic Python SDK:

```python
m = client.models.retrieve("claude-opus-4-8")
if caps := m.capabilities:
    caps.image_input.supported                 # vision
    caps.thinking.types.adaptive.supported     # adaptive thinking
    caps.structured_outputs.supported          # structured outputs
    caps.context_management.supported          # context management
```

Adaptive thinking is nested more deeply than the others, under `thinking.types.adaptive`. The `if` line is there because `capabilities` can be `None` in the Python SDK.